On one monitor, a TypeScript sample that deals with refused Claude requests. On the other, an empty PHP file. The developer of a museum audio-guide script generator is converting the first into the second line by line, guessing at method names as she goes.

She can stop converting. Refusal fallback, meaning the handling of a refused request, has runnable example programs in the Anthropic SDK repositories for Python, TypeScript, Java, Go, Ruby, C# and PHP. Each sits in the `examples/` directory of that language's repository, and each gives the exact syntax for its own language. Rust is the exception, with no such examples.

For her project the right place is `examples/` in `https://github.com/anthropics/anthropic-sdk-php`. The programs there show client-side middleware registration, fallback state and the server-side `fallbacks` param in PHP, so no method name has to be guessed.